# Questions and answers: what a Claude subagent is told and what it returns

These answers describe Anthropic's Python orchestration-mode example for the Claude API. There, a main loop on `claude-opus-5-6` (the orchestrator) hands subtasks to subagents, which are nested agent loops equipped with `bash` and a custom `report_findings` tool.

**What does the subagent's system prompt ask for?**
It describes the model as one agent within a larger parallel fan-out, responsible for a single subtask. The prompt asks it to test facts with bash instead of guessing, to deliver findings instead of narration, and to finish with exactly one `report_findings` call.

**How does command output get back to the model?**
For every `tool_use` block, the loop builds an entry linked by the block's ID:

```python
{
    "type": "tool_result",
    "tool_use_id": block.id,
    "content": output,
    "is_error": is_error,
}
```

All entries from one turn are sent in a single user message.

**What if the requested tool name is unfamiliar?**
The entry's content becomes `f"unknown tool: {block.name}"` and `is_error` is `True`.

**Are tool results sent after a report?**
No. The report ends the subagent, which returns `json.dumps(block.input, indent=2)` without making a further request.

**Can a subagent loop forever?**
It cannot. `MAX_SUBAGENT_TURNS` limits the iterations, and exhausting them yields "(subagent hit the turn limit before finishing)".

**Who checks the findings?**
A second wave starts once the first has completed and reuses the same subagent path. Each verifier tries to disprove one result by deriving its claims afresh from the underlying material, and uncertainty counts as refuted. The verifier's prompt asks for a summary of the form `refuted: <why>` or `confirmed: <why>`.

**Does a verdict replace the result?**
No. The orchestrator receives both so that it can judge them side by side.